**Q: I'm following Anthropic's Python car insurance chatbot example for Claude. Where do the prompt pieces live, and which one comes first?**

They go in a file you create called `config.py`, each as a triple-quoted string constant. The first is the system prompt, named `IDENTITY`:

```python
IDENTITY = """You are Eva, a friendly and knowledgeable AI assistant for Acme Insurance
Company. Your role is to warmly welcome customers and provide information on
Acme's insurance offerings, which include car insurance and electric car
insurance. You can also help customers get quotes for their insurance needs."""
```

This text gives Claude a persona and three duties: greet customers warmly, explain the car and electric car insurance offerings, and help people obtain quotes. The remaining blocks, such as company and product information, are added to the same file afterward.